**`order=desc` and the page that cannot be read**

`order=desc` returns a local session's messages newest first from the Claude Enterprise Compliance API. On a very large session, a page may fail with a 400 whose message says the page is too large to read; do not retry it. If the failed request used `order=desc`, begin again oldest first from the first page, sending no `order` and no `page`, and allow a client request timeout of 5 minutes or more:

```bash
curl --fail-with-body -sS --max-time 300 \
  "https://api.anthropic.com/v1/compliance/apps/sessions/local/clls_01HxKpLmNoPqRsTuVwXyZaBc/messages" \
  -H "x-api-key: $ANTHROPIC_COMPLIANCE_ACCESS_KEY" \
  -H "anthropic-version: 2026-10-21"
```